**Q: Consensus estimates and deal history: which tear sheets in the S&P Global skill use them?**

They go to different audiences with no overlap. The tear-sheet skill in the S&P Global plugin keeps consensus data in `/tmp/tear-sheet/consensus.csv`, with the columns `metric,fy_year,value,source`, and uses that file only for Equity Research tear sheets. Transaction history is kept in `/tmp/tear-sheet/ma-activity.csv`, with the columns `date,target,deal_value,type,rationale,source`, and that file serves only IB/M&A and Corp Dev (corporate development) tear sheets. Sales/BD tear sheets use neither one. Both are intermediate files, meaning the skill has Claude write data from the S&P Global MCP tools into them before the Word document is generated.